**Q: In plugin-dev's slash command template, RELATED COMMANDS is where I list what my command depends on, isn't it?**

No, dependencies go under REQUIREMENTS. In the `documentation-patterns.md` reference of the plugin-dev plugin's command-development skill, both headings belong to the HTML comment that documents a Claude Code slash command. REQUIREMENTS lists prerequisites: dependencies, permissions and environmental setup. RELATED COMMANDS makes connections, pointing the reader to similar commands, complementary commands and alternative approaches. The template's sample entries show the difference:

```markdown
REQUIREMENTS:
  - Git repository
  - Branch must exist
  - Permissions to read repository

RELATED COMMANDS:
  /other-command - Related functionality
  /another-command - Alternative approach
```